**Q: I'm new to legal tech, so bear with me. I assumed the Definely plugin for Claude just hands the contract's wording to the assistant and nothing more. Isn't that all it's for?**

No. Definely's Claude marketplace listing explicitly goes beyond wording: it says to use its MCP (Model Context Protocol) server to "ground legal reasoning in contract topology, not just text." Topology here refers to how the parts of an agreement connect, for example through definitions, cross-references and dependencies. The listing names two further uses. One is catching broken links and inconsistencies in a contract, and the other is explaining impacts clearly. These are Definely's own descriptions of what the server is for.